**I'm new to the Research Desk workshop for Claude Managed Agents. When the weekly memo job starts, does the agent have to do any setup before it can pull SEC filings?**

Yes. The weekly memo prompt, `research-desk/prompts/memo_task.md` in Anthropic's anthropics/cwc-workshops repository, makes EDGAR access the first step. It tells the agent to set an environment variable:

```
export EDGAR_IDENTITY="{edgar_identity}"
```

Here `{edgar_identity}` is a template placeholder in the prompt, not a literal value. The same step tells the agent to use the `edgartools` package "as documented in your edgartools skill." According to the workshop's README, `edgartools` is what the desk uses to read SEC filings, and it is the only Python in the system, running inside the agents' sandbox.